Selling a licensed font on its own is not allowed, and neither is selling any single component of it on its own, whether the files are in their original form or have been modified. This rule is the first of the five conditions in the SIL Open Font License Version 1.1, the license that Anthropic's anthropics/skills repository gives for the third-party fonts in its notices, such as Lora and Work Sans.